**Planning Opportunities in the Claude for Financial Advisors prep document**

Claude for Financial Advisors is an Anthropic plugin of workflows for Claude Cowork. Its `/pre-meeting` skill builds a prep document for a client review, and the file `skills/pre-meeting/templates/pre-meeting-template.md` sets that document's layout. The last four numbered parts are 5. Planning Opportunities, 6. Proposed Agenda, 7. Talking Points & Anticipated Questions, and 8. Action Items.

Part 5 opens with a checklist of seven items:

1. Rebalance
2. Tax-loss harvesting
3. Roth conversion
4. RMD / QCD planning (required minimum distributions and qualified charitable distributions)
5. 529 funding
6. Beneficiary & estate doc review
7. Insurance / liability gaps

The first three items carry labels that keep them short of advice. The rebalance line reports drift against the reference, as the portfolio platform gives it, and is marked "for discussion". The reference is the yardstick named in the document's Data Note, such as a dated IPS (investment policy statement) or an assigned model. Tax-loss harvesting carries the same "for discussion" label and lists the positions with unrealized losses that the portfolio platform or custodian returned. The Roth conversion line states what the data shows, for example an income change noted in the CRM, and its label is "worth modelling".

The beneficiary and estate line draws on a different system. It lists the documents uploaded during the period, tax returns included, according to the estate platform.

These labels fit the division of work that the plugin's README describes: Claude gathers, organizes and presents information, while the advisor exercises judgment, makes the recommendation and gives the advice.